Twice a year, a ski resort's booking team swaps out the service account behind its automation. After the latest swap, the engineer revoked the old account's access and assumed that everything it had launched was finished. A snow-report agent and a refund-sorting agent carried on regardless.

Both run on Claude Managed Agents through Claude Models on Google Cloud (Anthropic managed), the Claude API run by Anthropic with access handled by Google Cloud. Access is checked only when a session or deployment is created, so they keep running after the creator's access is revoked.

The rotation routine needs one more step: review the sessions and scheduled deployments (beta) that the old identity created. The same applies when removing a user. Unwanted deployments get paused, updated or archived. Unwanted sessions get a `user.interrupt` event with no `user.message` after it, then archiving or deletion once `idle`.